To see which personal preferences the current members of a Claude Enterprise organization have saved, send a GET request to the Compliance API with the organization's UUID in the path. That UUID fills the `org_uuid` path parameter, and the full route is `/v1/compliance/organizations/{org_uuid}/user_preferences`. The listing covers people who are members of the organization now. This endpoint is in beta.